**`client.organization.spendLimits.effective.list` (Anthropic TypeScript SDK)**

`client.organization.spendLimits.effective.list` lists effective spend limits for an organization. The method accepts a parameters object and issues GET /v1/organizations/spend_limits/effective. Its return type is `SpendSummariesPageCursor`, a name that refers to spend summaries and not to spend limits. The SDK property is camelCase (`spendLimits`), while the URL segment is snake_case (`spend_limits`).

```ts
client.organization.spendLimits.effective.list({ ...params }) // -> SpendSummariesPageCursor
```